**Troubleshooting: the Enterprise Frontier Safeguards card can't be selected on Claude Platform on AWS**

*Symptom:* In the Claude Console, you want Enterprise Frontier Safeguards (EFS, in beta) for a workspace, but you can't select the **Enterprise Frontier Safeguards** card or can't turn the feature on.

**Check the organization you are viewing.** Claude Console links open in the Anthropic organization that the browser is signed in to. Return to the **Claude Platform on AWS** service page in the AWS Console, select **Admin**, click **Sign in**, and only then follow the link.

**Check the prerequisites.** Setup needs the Admin role in the Claude Console, EFS access for the organization, and IAM permissions for your IAM principal.

**Check the workspace.** The Default Workspace can't use EFS. Because EFS covers every request to every model in a workspace, it belongs on a separate workspace when only some traffic should use it.

**Check for Legacy Zero Data Retention (ZDR).** The card isn't selectable for an existing workspace on **Legacy ZDR**. An organization with that arrangement follows this order:

1. Add the bucket and confirm that it passes **Test setup**.
2. Read the instructions for turning on EFS for a workspace.
3. Create a new workspace on the Workspaces page, selecting the card and choosing the bucket under both storage settings.
4. Optionally create and register your own key, then attach it on the workspace's Data retention page.
5. Check the setup.

If the card or bucket still can't be selected during that creation step, or the Claude Console doesn't finish creating the workspace, contact your Anthropic account team.